**Your storage said no: reading the code on a 400**

If your bucket refuses to let a flagged message be read, the Safety Cases API answers with status 400 and sets `error.details.error_code` to `storage_bucket_unreadable`. In some cases Anthropic has no way to tell a bucket refusal from a customer-managed key refusal. The code is then `customer_storage_refusal_unattributed`, and both the key and the bucket need a look. Once the problem is fixed, repeat the request, and bring it to your Anthropic account team should the error continue.